**Two entry points, one "No"**

Calling `/v1/skills` and sending `skills` in a `/v1/messages` request lead to the same retention outcome on the Claude API. In each case Anthropic's standard policy governs the skill data, and the usage falls outside HIPAA readiness, Legacy zero data retention (Legacy ZDR) and Enterprise Frontier Safeguards ZDR (beta). Organizations with HIPAA readiness enabled must keep protected health information (PHI) away from this feature, which is called Agent Skills.